A QA tester has been asked to try out a model that was trained to answer in JSON, and he needs to know what the request should contain. For a Claude model finetuned on Amazon Bedrock and hosted with Provisioned Throughput, the Claude Cookbook's August 2024 tutorial on finetuning Claude 3 Haiku builds the request body as a JSON string with four fields: `anthropic_version`, `max_tokens`, `system` and `messages`.

```python
import json

body = json.dumps(
    {
        "anthropic_version": "bedrock-2023-05-31",
        "max_tokens": 1000,
        "system": "JSON Mode: Enabled",
        "messages": [
            {
                "role": "user",
                "content": [{"type": "text", "text": "What is a large language model?"}],
            }
        ],
    }
)
```

The user message's `content` is a list containing a text block. The tester passes this string as `body` to `invoke_model` on the Python `boto3` `bedrock-runtime` client, with the Provisioned Throughput ARN as `modelId`.